In Claude Code's interactive mode, `Ctrl+C` acts differently depending on what the session is doing. During a running operation it interrupts that operation. With nothing running, one press clears the prompt input and a second press exits Claude Code. `Ctrl+D` is the dedicated exit key: the first press displays a confirmation hint, and the session closes only if a second press follows within 800ms. One exception applies to `Ctrl+D`. When the prompt contains text, it deletes the character after the cursor and does not begin an exit.